**How is a shader file for a Claude Code backdrop structured?**

*New to shaders. What goes in the file that the `Shader` element points to, and do I install a library?*

Claude Code supplies the `claude-code/shader` module, so you import helpers straight from it, such as `length`, `max`, `min`, `mix`, `picture`, `pointers`, `shader`, `smoothstep`, `values`, `vec2`, `vec3` and `vec4`. A pass is made with `picture(pixel => ...)`: the function runs once for each pixel and returns that pixel's color. The file's default export lists the passes, which run in order.

```typescript
import { picture, shader, vec3, vec4 } from 'claude-code/shader'

const glow = picture(pixel => {
  const alpha = 0.7
  return vec4(vec3(0.25, 0.55, 1) * alpha, alpha)
})

export default shader({ passes: [glow] })
```

Shader backdrops appear in the Desktop app's Code tab with Claude Code v2.1.326 or later.